**Keeping a plugin's paths portable**

Because Claude Code plugins end up in different install locations, certain ways of writing a path should be avoided entirely. A home directory shortcut like `~/plugins/...` is one. An absolute path typed in by hand, like `/Users/name/plugins/...`, is another, and the third is a command that relies on the working directory with `./scripts/...`. Anthropic's plugin-structure skill says never to use these three forms and to start the path from `${CLAUDE_PLUGIN_ROOT}` instead, for example `bash ${CLAUDE_PLUGIN_ROOT}/scripts/run.sh`.